**`ToolParam` in the Anthropic Python library**

`ToolParam` is a type in the Anthropic Python library, imported from `anthropic.types`. Wrapping a Claude tool schema dictionary in it gives better type checking. A tool schema is the definition that describes a function Claude can call.

```python
from anthropic.types import ToolParam

get_current_datetime_schema = ToolParam({
    # your schema dictionary here
})
```

`ToolParam` is not strictly necessary for functionality, but it prevents type errors when the schema is used later in the code.